**MCP Apps**

MCP Apps is an official extension to the Model Context Protocol (MCP), kept in the `modelcontextprotocol/ext-apps` repository. It allows MCP servers to display interactive UI elements inline within conversations in conversational MCP clients. Charts, forms and video players are examples of such elements. MCP Apps is at the Stable stage of the extension lifecycle, so its behavior is fixed within a protocol revision.